**Letting only one person direct-message the Telegram bot**

Ngozi, a technical writer, has a Telegram bot connected to the Claude Code session that builds her manuals. She wants her own account linked to it and nobody else sending it direct messages.

The Telegram channel for Claude Code handles this with pairing and an allowlist policy. A channel is an MCP server that pushes events into a running session, and the feature is in research preview. With Claude Code running with `--channels`, Ngozi opens Telegram and sends any message to her bot, which replies with a pairing code. Back in Claude Code, she runs:

```
/telegram:access pair <code>
```

Then she locks down access so that only her account can send direct messages:

```
/telegram:access policy allowlist
```

If the bot never answers, she should confirm the session was started with `claude --channels plugin:telegram@claude-plugins-official`.